**Claude Tag API: status and availability**

The Claude Tag API manages Claude's settings for Slack channels and Slack workspaces, such as whether Claude is on and which model it uses by default. The API is in beta, and its beta header value is `experimental-claude-tag-2026-10-21`. Only Claude Enterprise organizations have access to it, so an organization on any other plan can't use the Claude Tag API.